**Does detecting the message stop need a newer C# package?**

*A colleague left a note saying to call `TryPickMessageStop` on stream events from the Claude API. My `RawMessageStreamEvent` has no such member. I figure I'm missing an import or an upgrade. Which is it?*

The name in the note is the problem. The Claude API C# SDK has no `TryPickMessageStop`; the method to call is `TryPickStop`. TryPick method names on `RawMessageStreamEvent`, the type of each streamed event, drop the `Message`/`Raw` prefix. The same rule produces `TryPickStart` and `TryPickDelta`. Take care not to confuse `TryPickStop` with `TryPickContentBlockStop`, which is a separate method on the same type, alongside `TryPickContentBlockStart` and `TryPickContentBlockDelta`.